**Q: Where does Legal Data Hunter get its documents?**

From official registries, by its own account. Legal Data Hunter, a legal-database plugin in the Claude marketplace, says it ingests documents directly from these registries, and it names six of them: Légifrance, EUR-Lex, BOE, RIS, the Bundesgerichtshof and the European Court of Human Rights. It adds that there are 180+ more beyond those six. This count of registries is a different number from the count of jurisdictions: the same listing gives 160+ jurisdictions and 23M+ documents for the database as a whole. All of these figures and names are Legal Data Hunter's claims about its own product.